**Looking for settings that a small conversation doesn't have**

Ingrid leads a four-person legal research team that works with Claude in a private Slack message. She wants to give Claude standing directions for that conversation alone, hook up a tool only for them, and fork a long thread. She can't find where to do any of it.

These are differences between a channel and a group DM in Claude Tag. A group DM, a Slack direct message among several people, has no Configure page, so it can't be given its own instructions or connections. A thread also can't be forked from a group DM.

In the group DM, Claude uses the connections, instructions, and repositories that an admin set for the workspace and the organization. Since Ingrid's team needs its own instructions, its own connection, and forking, a Slack channel is the place for that work.